Before touching a block of tool output, TypeScript code built on the Claude API's SDK tool runner (beta) narrows things down in three steps. It confirms that the turn stopped for `"tool_use"`, falling back to `null` if not. It rules out string content so that there are blocks to loop over. It picks out the `"tool_result"` blocks, which can receive a field such as `cache_control` to switch on prompt caching. The message under inspection is supplied by `runner.generateToolResponse()`.

```typescript
for await (const message of runner) {
  const results =
    message.stop_reason === "tool_use" ? await runner.generateToolResponse() : null;

  if (results && typeof results.content !== "string") {
    for (const block of results.content) {
      if (block.type === "tool_result") block.cache_control = { type: "ephemeral" };
    }
  }
  console.log(message.content);
}
```